`approvedInputs` is an entry at the top of `fresh-cases.json`, the file that lists outputs from newly invented test inputs in the Code Modernization plugin's `modernize-verify` workflow. It maps an input id to a reason, once per input, for a difference between old and new behavior that the notes call intended:

```json
"approvedInputs": {"F23": "why"}
```

Two other places can hold such an approval: `approvedDifference` in a single case, or the table in `BASELINE.md`. A person writes the record in every one of these places, and Claude never does.